An instructor is building a quiz site for a course on AI APIs. One card per feature lists where it runs and how its data is handled, and the card on Claude deciding for itself when to reason still has blanks.

That feature is adaptive thinking: for each request, Claude determines whether to think and for how long. The card can be filled in as follows.

| Item | Status |
| --- | --- |
| Models | Select models |
| Zero data retention | Eligible, with restrictions that apply to Covered Models |
| HIPAA readiness | Eligible |
| Applicable endpoint | `/v1/messages` |

A quiz answer that says only "eligible" for zero data retention would be incomplete, because the Covered Models restrictions are part of the status. Likewise, "works on every Claude model" would be wrong, since adaptive thinking is offered on select models only.